**One payload for channels and workspaces: the setting that breaks it**

A provisioning tool might reuse a single settings payload for both Slack workspaces and Slack channels in the beta Claude Tag API for Claude Enterprise organizations. If that payload includes the value below, the workspace request fails with `400`:

```json
{"type": "always_awake"}
```

Any other non-`null` mode fails there too, and also on a channel that can't store a mode. The reason is that only channels hold `reply_mode`, so a workspace's JSON shows `null` for it on every read.